`anthropic.MessageCreateParamsContainerUnion{OfString: anthropic.String(id)}` passes a container id back to the Messages API from an Anthropic Go SDK program that uses no Agent Skills. Two occasions for it are a continuation of a turn that stopped with `pause_turn` and a later request that should keep files from an earlier one. Requests with skills carry the id in `OfContainers` instead. The variant is non-beta.

```go
if response.Container.ID != "" {
    next.Container = anthropic.MessageCreateParamsContainerUnion{
        OfString: anthropic.String(response.Container.ID),
    }
}
```